The Pi Security plugin for Claude provides 21 tools, according to its listing in the Claude marketplace. By name, they cover design reviews, findings, gatekeeper issues and pull requests, a knowledge base, remediation plans, playbooks, report upload and threat models. Twenty of the tool names begin with the prefix `pi_`, as in `pi_findings_list` and `pi_knowledgebase_query`. The one exception is `whoami`, which has no prefix.